"Surface looks wrong" is a finding with no measurement behind it, yet it still has to be recorded. The handling is to write it down as it was observed, mark it with the subjective flag, and add a note saying that no measurable requirement was cited. This is the edge-case rule for subjective findings in `ncr-writeup`, the skill in Anthropic's Claude for Manufacturing plugin that produces nonconformance reports (NCRs).